**Suppress Notification Stream** is an option in the MCP Inspector's **Server Settings**. It skips the standalone `GET` notification stream that a legacy connection opens after `initialize`, which makes it possible to inspect a server that cannot serve a second concurrent request. The option is legacy-only, covering the protocol era before the 2026-07-28 revision. It does not apply to modern connections, since those never open the stream in the first place.